**Trading thoroughness for fewer tokens**

Some tasks deserve a thorough treatment from Claude, while for others a developer would rather give up some thoroughness and use tokens more efficiently. Claude Platform exposes that choice as a control over the number of tokens Claude puts into its response. The name of this feature is effort.